**I was going to archive our Claude Managed Agents agent over the holidays and restore it in January. Archive works like a soft hide, right?**

No, and that plan would cost you the use of the agent. In Managed Agents (beta), archiving an agent is permanent. An agent is the saved configuration that sessions reference, and once it is archived it becomes read-only and new sessions cannot reference it. Sessions that already exist continue.

The API has no unarchive operation, so archived is the agent's terminal state. If you want to start sessions against this agent in January, don't call `client.beta.agents.archive` (Python and TypeScript) or `POST /v1/agents/{agent_id}/archive` on it. Leave it as it is until you are finished with it for good.